A support lead named Farid is writing help-desk scripts before staff get Claude in Outlook and Word. He expects calls about expired sessions and wants to know whether people must sign in again every time their token runs out.

His company uses keyless Foundry sign-in, in which the Claude add-in for Microsoft 365 authenticates to a Microsoft Foundry resource with each user's Microsoft Entra ID token. The add-in acquires that token through Nested App Authentication inside Office and sends it to `<resource>.services.ai.azure.com` as `Authorization: Bearer`. It renews the token silently before expiry, and it re-authenticates once if Azure rejects a token early. A Microsoft sign-in prompt appears when silent sign-in is not available. On a first sign-in, the add-in then connects automatically, so Farid's script needs no extra connect step at that point.